**We have teams in several parts of the world. Does Snowflake's Cortex Analyst handle global deployment, and how long does a rollout take?**

Anthropic's Snowflake case study addresses both points in its list of what Cortex Analyst, the Snowflake tool integrated with Claude, offers customers. For global use, it lists cross-region inference, which enables global deployment and access. On timing, the study says Cortex Analyst enables deployment of sophisticated AI applications in days instead of months. That time frame is the case study's own claim about Cortex Analyst.